**Can I hand `sessions.create` a local path so a Claude Managed Agents session starts with my data file in place? Using the Ruby gem.**

It takes two calls, and the local path goes to the first. Upload the file, which returns an object with an `id`, then reference that ID in the `resources:` array when you create the session:

```ruby
require "pathname"

file = client.beta.files.upload(file: Pathname("data.csv"))

session = client.beta.sessions.create(
  agent: agent.id,
  environment_id: environment.id,
  async_tools: {type: "enabled"},
  resources: [{type: "file", file_id: file.id, mount_path: "/data.csv"}]
)
```

Two different paths are in play. `Pathname("data.csv")` points at the file on your machine, while `mount_path` sets where the file is mounted for the session. Both calls live in the SDK's beta namespace.